### Two consecutive November 2026 releases of the Anthropic PHP SDK

Images with oversized dimensions got a dedicated error code in the Anthropic PHP SDK on 2026-11-20, when version 1.12.0 added `image_dimensions_too_large`. The release before it, 1.11.0 of 2026-11-19, dealt with the Admin API. Its plugin methods gained an error named `sandbox_egress_restricted`, and administrators gained access from PHP to a set of Claude Code settings known as Claude Code managed settings.